**Q: What is `external_key_id` on an Anthropic Workspace?**

It is the ID of the customer-managed encryption key (CMEK) configuration that the Workspace uses. When the field is set, data stored for that Workspace is encrypted with the referenced key. Setting it requires CMEK to be enabled for your organization, and the key configurations themselves are created with the External Keys API. In the Anthropic Terraform provider, the `anthropic_workspaces` data source exposes the value as a read-only string on each entry of `items`:

```hcl
data "anthropic_workspaces" "all" {}

output "keys_by_workspace" {
  value = { for w in data.anthropic_workspaces.all.items : w.id => w.external_key_id }
}
```